Four small services make up a moving company's quote system, and each runs somewhere different: a Kubernetes cluster, Google Cloud, Azure and a GitHub Actions job. All call the Claude API directly. The architect assumes that dropping API keys means writing her own token-signing code four times.

Workload Identity Federation needs a JWT signed by an identity provider, which the Anthropic SDK exchanges for a short-lived Anthropic access token. On most platforms that JWT is already available to the workload, so she only has to fetch it from the right place:

- **GitHub Actions:** the OIDC endpoint
- **Azure:** the Instance Metadata Service (IMDS)
- **Google Cloud:** the metadata server
- **Kubernetes:** a projected service-account token

Each of her four environments appears on that list. A workload on some other platform must still be able to obtain an identity token from an OIDC-capable provider.